One slow event can hold up every event behind it, a problem called head-of-line blocking, and events can pile up while the LLM works on something else. An MCP client SDK can address the blocking by giving each subscription its own queue, so that the agent framework works through events by priority or concurrently. It can order waiting events by recency, severity or event type. The Model Context Protocol Events extension (SEP-3415, created 2026-10-05) calls this client-side prioritization.